Refusals in a Claude API eval are graded outcomes with a metric of their own, so that their zeros are not summed with capability failures. One kind of stop gets the same treatment, on the condition that the app fails to recover from it. The harness tracks it separately, does not file it as an error, and never awards a pass to its partial output. That stop is `schema_enforcement_failed`.